**Anthropic and Deloitte's modernization webinar: anything on retiring mainframe batch jobs?**

Mainframe batch jobs are one of the listed topics. Under the heading of real-world modernization strategies, the on-demand webinar "Transform Legacy Systems into Strategic Assets: Code Modernization with AI" covers tested frameworks for decommissioning legacy mainframe batch jobs with serverless functions. The topic has two halves: legacy batch jobs on the mainframe are what gets retired, and serverless functions are the means used to retire them. It sits within the wider theme that Anthropic and Deloitte set for the session, which is how leading enterprises use agentic AI to accelerate modernization initiatives.